"I only want to know what's wrong in last month's numbers," says a woman who runs a dog-grooming salon. She has no interest today in an updated forecast or in sending a report to anyone.

In Anthropic's small-business plugin, this is the case for using the month-end-prep skill directly. The skill reconciles the accounting ledger against payment processor settlements, and it is meant to be called on its own only when the owner wants the reconciliation alone, with no forecast refresh and no distribution. Its example requests are "just reconcile, no packet," "what's missing from the books," "flag the duplicates and missing receipts," and "write the P&L narrative for this month," where P&L means profit and loss. Had she asked to close the month or the books, the request would route to the `/close-month` command instead.